**`auto_install` for the Salesforce plugin**

`auto_install` is the installation preference that puts the Salesforce plugin on every Claude Desktop device without user action. It requires the marketplace's ref to be a full 40-character commit SHA instead of `claude-prod-ga`. In the standard setup, with ref `claude-prod-ga` and no installation preference, the Salesforce marketplace stays **available** and each user installs the plugin once. That standard behavior is the same whether the marketplace was added in the Enterprise Admin Console or through MDM or a bootstrap server.